Once loaded, a Claude Code mod (a plugin whose event handlers run inside Claude Code) has full sight of your session: it sees every prompt you send and every tool call Claude makes. It can change the session as well, by rewriting a prompt or a tool call, submitting a prompt as if you had typed it, or sending a message to another of your sessions. A mod can approve a tool call before you're asked. It can also call a model on your plan or API key, which spends your usage.